**Q: Two teams here are arguing over who owns the client assertion for Claude Platform OAuth: the identity team or the app back-end team. Who does what?**

Each team has a job. The client assertion is a short-lived JWT that authenticates your OAuth app. Your identity provider, the JWT-signing service in your own infrastructure, issues and signs it. Your back end then sends it to `auth.claude.com` in the request body, as `client_assertion`, alongside `client_id` and `client_assertion_type`.

The claims reflect that split. The assertion's `iss` is your identity provider's issuer, and its `aud` is your app's configured audience, not your client ID or the full endpoint URL. Credentials placed in a URL query string are rejected. These details belong to a Beta Service and can change during the beta.